**Block or allow feels too blunt for our community. Can Claude moderation be more graded?**

*We have obvious abuse that should disappear immediately, plus a lot of borderline stuff we'd like a person to look at.*

Yes. Moderation with Claude doesn't have to be a binary classification. You can define several categories that represent different risk levels and have Claude assign one to each message. Multiple levels let you adjust how aggressive your moderation is.

One arrangement fits your case: automatically block queries rated high risk, and flag users who accumulate many medium-risk queries for human review. Anthropic's Python example uses four levels, from 0 (no risk) to 3 (high risk), and the returned level can drive automated filtering or a review step in your larger system.